Sending a message to Claude and administering an organization take different kinds of API key. Among Claude Platform's two key types, the one for Messages, Files or Managed Agents requests is the Developer API key. Organization management and reporting, for example through the Compliance API or the Admin API, use the other type, the Admin API key. An application holding only that second key has no way to call Claude with it.